**Q: So in Panther's view, people decide which signals matter and Claude makes the first call on risk. Have I got the division of labor right?**

Yes, that is how Panther founder Jack Naglieri frames it in Anthropic's case study on the cloud security monitoring platform. He says: "Security teams are best served to create signals relevant to them, while Claude can be our first line of defense in judging the overall risk level." The team creates the signals, and Claude, accessed in Amazon Bedrock, gives the first judgment of overall risk. Naglieri compares this favorably with routing everything to a person: "This pattern is very scalable and high fidelity versus always putting a human on the receiving end."